**I fixed our media size cap so it stops dropping old images, but the pair diff didn't budge. Can I still report it as a win, since production surely hits that path?**

Not on that evidence. In a Claude API preserved-thinking migration (Claude Opus 5.5, for example), the pair diff is the `prefix_diff.py` output listing history edits on the two requests where reasoning was first invalidated. An unchanged result has two explanations: the diagnosis was wrong, or your test slice of replayed conversations never exercised that code path.

If none of the slice's conversations reached the size cap, extend the slice with some that do and measure again. The claim about what the fix achieved should stay as narrow as the measurement supports.